A security architect at a hosting company wants his own program to say yes or no to every outgoing web request from a workload. He asks how a filtering component would receive traffic and who would have the final word.

In the Anthropic Sandbox Runtime (srt), the standalone `srt proxy` command splits those jobs. It accepts connections on a listening socket that the host hands in. It terminates every CONNECT, the HTTP request that opens a tunnel, in-process. It forwards a request only when a decider allows it. The decider is a separate process, and the proxy reaches it over another inherited descriptor.

His host therefore supplies two things: the listening socket and the descriptor that leads to the decider. The command line, the decider protocol and the security model are described in `docs/srt-proxy.md`.